Questions about FIPS or other cryptographic standards for bringing your own encryption key to Anthropic have a specific place to go. Open the resources page of Anthropic's Trust Center, https://trust.anthropic.com/resources, and look for the document on customer-managed encryption keys. It is the CMEK whitepaper, and it covers those standards.